**Q: I've covered the state and answer callbacks for Zoom AI Query on Windows. Is there anything in the event interface for incoming requests to enable, start or send?**

`IMeetingAICompanionQueryHelperEvent` in the Zoom Meeting SDK for Windows has four callbacks for request handling: `onReceiveRequestToEnableQuery`, `onReceiveRequestToStartQuery`, `onReceiveRequestToSendQuery` and `onQueryEnableActionCallback`. Each receives its own handler type. The Windows AI Companion example in the partner-built Zoom plugin (anthropics/knowledge-work-plugins) overrides all four with empty bodies:

```cpp
void onReceiveRequestToEnableQuery(
    IMeetingApproveEnableQueryHandler* pHandler) override {}
void onReceiveRequestToStartQuery(
    IMeetingApproveStartQueryHandler* pHandler) override {}
void onQueryEnableActionCallback(
    IMeetingEnableQueryActionHandler* pHandler) override {}
void onReceiveRequestToSendQuery(
    IMeetingApproveSendQueryHandler* pHandler) override {}
```

The three `onReceiveRequestTo...` callbacks take approve handlers, while `onQueryEnableActionCallback` takes an `IMeetingEnableQueryActionHandler*`.